Hana, a translator, has a file on her laptop that she already exported and downloaded from claude.ai. Her company now uses Claude Desktop on third-party (3P), and the firewall team says that opening new hosts will take weeks. She assumes she must wait.

She doesn't need the firewall change. Import from claude.ai, which an administrator enables through `claudeAiImport` with `enabled` set to `true`, uses its network hosts only while a user signs in to claude.ai and fetches an export in the import wizard. Importing an export file that is already downloaded needs none of those hosts.

A colleague with no downloaded file, who wants the wizard to sign in and fetch the export, does depend on the import hosts, such as `claude.ai`, `assets-proxy.anthropic.com`, and `storage.googleapis.com`, being allowed on the perimeter firewall.